**Q: Is async tool calling covered in the Claude API's tool use overview, or does it live somewhere else?**

It has its own pages. The overview at `https://platform.claude.com/docs/en/agents-and-tools/tool-use/overview.md` covers the fundamentals: the schema for defining a tool, the `tool_choice` options and the handling of tool results. Async tools get seven separate pages in the same folder, `https://platform.claude.com/docs/en/agents-and-tools/tool-use/`:

- `async-tools.md`
- `make-tool-calls-async.md`
- `async-tool-loop.md`
- `handle-async-tool-output-safely.md`
- `manage-async-tool-calls.md`
- `async-tools-with-other-features.md`
- `async-tool-errors.md`

Replace `overview.md` in the URL with any of these names to reach that page. For example, the page on async tool errors is `https://platform.claude.com/docs/en/agents-and-tools/tool-use/async-tool-errors.md`.